**Q: What does the tail of turn lengths look like for Claude in an agent loop? I want data before picking a ceiling.**

The tail is thin. Anthropic recorded turn lengths in its repository-task agent runs with the output cap at 128,000 tokens.

- **Claude Opus 5.5:** 0.56% of turns exceeded 16,384 tokens. The longest was about 61,000, so none passed 64,000.
- **Claude Fable 5.1:** 0.46% of turns exceeded 16,384 tokens. Of 14,331 turns, 2 passed 64,000, and one reached 128,000.
- **Claude Fable 5.2:** 303 of 17,750 turns (1.7%) exceeded 16,384 tokens and 7 passed 64,000, counting turns of attempts that were canceled and run again.

Rare turns still matter: in the Opus 5.5 and Fable 5.2 runs, one turn reaching the cap ended the attempt.